The official MCP Registry, a preview-stage repository of Model Context Protocol (MCP) servers, prohibits submitting data with the intent of confusing or misleading others. Its Terms of Service give a non-exhaustive list of examples: spam, off-topic marketing content, servers posted in a way that falsely implies affiliation with or endorsement by a third party, and the same or similar servers posted repeatedly under different names. Developers also agree not to promote or facilitate unlawful online gambling or disruptive commercial messages or advertisements.